"Managed Agents" is the heading of a two-lesson part of Claude Platform 101, a course on Claude Academy. Its first lesson is "What are managed agents?" and its second is "Building your first managed agent". The part sits after "Extending your agent" and before "Building with Claude Code" in the course outline.